Belonging to Anthropic's AWS organization (`aws:PrincipalOrgID`) is necessary but not enough to use the five retained-data roles of an Enterprise Frontier Safeguards (EFS) customer-held S3 bucket, which end in `ingest`, `read`, `maintenance`, `media-erasure` and `verify` after `anthropic-efs-<role_digest>-`. The caller's `aws:PrincipalArn` must match `anthropic-storage-broker-*` in Anthropic's account, the call must carry the bucket's `sts:ExternalId`, and its `sts:SourceIdentity` must be one listed for that role. `AnthropicRolesAssumeWithExternalIdAndPurpose` is the statement that checks all four. `AnthropicRolesNameTheirPurpose` grants `sts:SetSourceIdentity` and checks three, omitting the external ID.